A graduate student cleaning up data-analysis scripts with Claude Code hits her claude.ai usage limit late in the evening, partway through a long task. She wants to know whether she has to come back after the reset and restart the work by hand.

Since version 2.1.234 she doesn't. Claude Code, Anthropic's agentic coding tool for the terminal, continues the session automatically once the claude.ai usage limit resets.

Her labmate prefers the opposite. He wants to decide for himself when work resumes after a limit. The behavior can be switched off: run `/config` inside Claude Code and turn off the option labeled "Continue automatically at usage limit".